**Which request parameter disables the prompt-injection check on browser tool results?**

The opt-out goes through Anthropic support: get in touch at https://support.claude.com/en/ and ask to have the check turned off. When you use Claude's browser use tool (`browser_toolset_20260801`), classifiers automatically scan what the browser returns, such as page text or screenshots. On spotting a possible prompt injection, they steer the model to check whether the instruction came from you before acting on it.

That protection doesn't suit every use case, and a workflow with no human in the loop is one example. Whether the classifiers are on or off, your own safeguards still matter, including an isolated browser environment, a domain allowlist, and URL scheme checks in your `navigate` handler.